The custom SAML app named "Claude" is the first thing a Google Workspace admin builds when setting up single sign-on (SSO) for Claude on a Team plan, Enterprise plan, or Console organization. In the Google Admin console, the path is Apps → Web and mobile apps → Add app → Add custom SAML app. After naming the app and clicking "Next," the admin downloads the IdP (identity provider) metadata XML. That file is uploaded in Claude's WorkOS setup flow when the flow prompts for it.